An online bike shop keeps a curated set of repair guides for its support agent and does not want the agent rewriting them. The guides sit in a Claude Managed Agents memory store (public beta), a persistent collection of text documents attached through a session's `resources[]` array.

Only two fields of the entry are required: `type`, set to `"memory_store"`, and `memory_store_id`, a `memstore_...` ID. The `access` field is optional. Leaving it out gives `"read_write"`, which lets the agent create, edit and delete files under the mount. The shop should set `"read_only"` explicitly, as in this Python SDK call:

```python
session = client.beta.sessions.create(
    agent=agent.id,
    environment_id=environment.id,
    resources=[
        {"type": "memory_store", "memory_store_id": store.id, "access": "read_only"}
    ],
)
```